**Claude Opus 5.5 in C#: which values of `Thinking` are valid?**

You have two working choices, and they are equivalent: leave `Thinking` off `MessageCreateParams` entirely, or send `ThinkingConfigAdaptive`. Thinking is always on for Claude Opus 5.5, and the same holds for Claude Opus 5.6 and Claude Sonnet 5.6.

Two other settings in the Anthropic C# SDK are rejected on these three models:

- `ThinkingConfigDisabled` returns a 400, and it does so at every effort level, so lowering the effort does not make it acceptable.
- A thinking budget, `new ThinkingConfigEnabled { BudgetTokens = N }`, also returns a 400.

If your goal is lighter or deeper reasoning, adjust `OutputConfig.Effort`, which is the setting that controls thinking depth on these models.